Any tool call that has no result yet, whatever the reason, is called "open" in a Claude Managed Agents session that uses the beta async tools feature. A narrower case is the call that can't proceed until your side acts: your application owes it a confirmation or a result, or, in a self-hosted sandbox, your worker does. During that time the call is said to "wait on you."